A newly hired finance manager at a growing software company is drafting a review policy. She has percentage cutoffs for when a miss against plan needs explaining, but no idea what dollar amount to write beside them.

The variance-analysis skill in Anthropic's finance plugin (repository anthropics/knowledge-work-plugins) does not fix a dollar figure. Its recommended framework lists the dollar materiality threshold, the amount above which a variance requires investigation, as organization-specific, and says to set it based on the organization's size. As a guide, it gives 0.5%-1% of revenue as common practice for income statement items.

If her company's revenue were $20 million, that range would work out to $100,000 to $200,000. The choice matters because the skill's framework triggers investigation when either the dollar threshold or the percentage threshold is exceeded. The 0.5%-1% range is described as common practice and is stated for income statement items.